**Our verifier only knows ECDSA. When a key type it can't handle appears in the Access Transparency keys response, what's the safe order of operations?**

Read `algorithm` first, and drop any key you don't support before you touch its `verifier_key` string. For the beta transparency log, that applies to the `log_keys` array from `GET /v1/compliance/transparency_log/keys`. In Python, with the parsed JSON in `body`:

```python
supported = {"ecdsa_p256_sha256"}
usable = [k for k in body["log_keys"] if k["algorithm"] in supported]
```

Only the entries in `usable` get parsed. Ship this before February 5, 2027. On that date the ML-DSA-65 key starts signing checkpoints, and `log_keys` lists it, with algorithm `ml_dsa_65`, once it does.